Dariela runs the back office of a regional furniture importer and has been asked to judge whether her two in-house developers could build something with Claude. She wants one structured path for them instead of a pile of bookmarked articles.

Claude Platform 101, a course on Claude Academy, gives her that path. Its lessons sit under five headings, in this order: "What is the Claude Platform?", "Teaching your agent", "Extending your agent", "Managed Agents" and "Building with Claude Code". A quiz follows the lessons.

Because the headings run from an introduction to the platform through agents and on to Claude Code, Dariela can send both developers to the same course. They find it in Claude Academy under Courses, listed as Claude Platform 101, and can work through the five groups in sequence before taking the quiz.